A technical writer named Tomasz has joined a company that makes a fitness app. The design documents describe what the app was meant to do, but he has to document what it really does, and he wonders whether the team keeps any common account of that.

His team uses Revyl, so the place to look is Revyl Atlas. Revyl's listing in the Claude marketplace describes Atlas as "your team's shared record of how your software actually behaves, built from what agents and people run on real devices." Two details matter to Tomasz. The record is shared across the team, and according to Revyl it comes from runs on real devices, carried out by both agents and people.

Tomasz can reach Atlas from Claude by connecting the Revyl plugin, which lets him open the Atlas map of an app's screens and flows.